**Q: Some segments in my transcript are empty after a web search. Is that a bug, or can I use them to show "Searched for…" in my chat UI?**

They're intentional. In Claude for Foundation Models, the beta Swift package for the OS 27 betas, a response entry's segments follow the order the model produced them. Prose sits in text segments, and an empty segment holds the place of each server-side search, fetch, or code run. Ask the entry what a segment represents:

```swift
for case .response(let entry) in session.transcript {
  for segment in entry.segments {
    if let activity = entry.claudeServerToolActivity(for: segment) {
      if case .webSearch(let search) = activity.content { print("Searched for \(search.query)") }
    } else if case .text(let text) = segment {
      print(text.content)
    }
  }
}
```

A call appears as soon as the model issues it. Its `outcome` is filled in when the result arrives in the same response.